Both a user's message and a decision on a paused tool call travel to a Claude Managed Agents session the same way in Go. Each is an element of a slice of `anthropic.BetaManagedAgentsEventParamsUnion`, set through `OfUserMessage` or `OfUserToolConfirmation`. That slice becomes the `Events` field of `anthropic.BetaSessionEventSendParams`. The Go SDK's beta method that delivers it to the session with the given ID is `client.Beta.Sessions.Events.Send`.

```go
events := []anthropic.BetaManagedAgentsEventParamsUnion{{
    OfUserMessage: &anthropic.BetaManagedAgentsUserMessageEventParams{
        Content: []anthropic.BetaManagedAgentsUserMessageEventParamsContentUnion{{
            OfText: &anthropic.BetaManagedAgentsTextBlockParam{Text: "Summarize the repo README"},
        }},
    },
}}
if _, err := client.Beta.Sessions.Events.Send(ctx, session.ID, anthropic.BetaSessionEventSendParams{Events: events}); err != nil {
    panic(err)
}
```